`ANTHROPIC_API_KEY`, `ANTHROPIC_AUTH_TOKEN` and a profile are first-party credentials, and none of them is allowed to reach a platform's host. Keeping them away from that host is required of each platform client under the rules the Claude SDKs share. Contributors to the TypeScript SDK, `@anthropic-ai/sdk`, can read the rule under the heading on platform clients in the CLAUDE.md file of the anthropic-sdk-typescript repository.